A security engineer reviewing a colleague's setup asks which secrets an agent could print if it simply looked around its sandbox. The Archil EDGAR demo in anthropics/claude-quickstarts, which runs analyst agents over SEC filings, uses three credentials:

- The environment key claims work and goes into each sandbox for `ant beta:worker run`.
- The Archil mount token goes into each sandbox for `archil mount`.
- The Archil API key stays on the host.

An agent runs bash in its sandbox and can read the two tokens there. The sandboxes therefore protect the host, but they do not protect sessions from each other. The demo's README says to scope the token to a disk that holds nothing else, so the engineer checks that the colleague's EDGAR disk carries no unrelated files.